A podcast network wants show notes for its whole back catalogue. The developer estimates 50 million tokens of transcripts going in and 5 million tokens of notes coming out, and her script currently loops through episodes one call at a time. Finance has asked for a number.

On Claude Opus 5.5 (`claude-opus-5-5`), the base price is $4 per million input tokens and $20 per million output tokens. At those rates the job costs 50 × $4 = $200 for input and 5 × $20 = $100 for output, or $300 in total.

Sending the same work through the Batch API halves the bill, since batch requests get a 50% discount on both input and output. That works out to $2 and $10 per million tokens on Opus 5.5, so the catalogue would cost $100 plus $50, or $150.